**400 on session create after adding `user_location`**

*Domains unchanged and properly formatted. I passed `tools` at session create with a new location for `web_search` and got rejected. What else does Claude Managed Agents check?*

Beyond domain format, it applies provider-dependent checks on agent create and update, and on any session create or update that supplies `tools`. Three things fail them: an invalid IANA `timezone`, an unsupported `user_location.country`, and a domain that Anthropic's crawler may not access. For the country case, the error message ends `not a country the search provider supports`. Since only the location changed, check `country` (a two-letter uppercase ISO 3166-1 code) and `timezone` first. A well-formed value looks like this:

```json
"user_location": { "type": "approximate", "country": "US", "timezone": "America/Los_Angeles" }
```